# Promptless on the Claude Marketplace

Promptless is a documentation plugin listed on the Claude marketplace at claude.com/marketplace/plugins/promptless. Its tagline is "Search, read, and edit your documentation," and the stated aim of connecting it to Claude is to keep documentation accurate and up to date without leaving the conversation.

The listing names three things Claude can do once Promptless is connected. Claude can search across every page of the documentation, it can read and edit content directly, and it can ship changes. The claim therefore covers more than lookup: it runs from finding a page through to delivering the edited result.

Three kinds of work are put forward as a good fit. One is repair, meaning fixing pages that have become outdated after a product change. Another is new writing, where content is drafted alongside the code it documents. The last is structural, reorganizing sections of the documentation as the product grows.

These abilities reach Claude through tools, the named operations that the plugin makes available. The Promptless listing shows 19 of them. Going by their names, most concern documentation, suggestions or tasks. Two stand apart from those groups: `connect_integration` and `get_account_status`.